An IT administrator at a law office has been asked to hand a contractor "whatever is needed" to connect an internal script to Zoom, and she wants a precise list. The `zoom-oauth` skill, the authentication reference in the Zoom plugin for Claude (anthropics/knowledge-work-plugins), names the prerequisites for Zoom OAuth.

First, a Zoom app must have been created in the Zoom Marketplace at marketplace.zoom.us. Second, that app's Client ID and Client Secret are required. A third item applies only to Server-to-Server (S2S) OAuth, the flow for backend automation without user interaction: the Account ID.

The contractor's script runs unattended on the office's own account, which the skill matches to S2S OAuth. She therefore creates the app in the Marketplace and collects three values: Client ID, Client Secret and Account ID.